**Which clouds can cut off a streamed Claude reply for policy reasons?**

*Filling in a platform comparison for our Messages API client. Where can a safety check stop a response mid-stream, and is it limited to certain models?*

It can happen on every listed platform and with every model. The behavior is called a streaming refusal: a safety classifier halts a response while it streams. In the Messages API, its status is Available, for all models, on these seven platforms:

- Claude API
- Claude Platform on AWS
- Amazon Bedrock
- Amazon Bedrock (bedrock-runtime)
- Claude Models on Google Cloud (Anthropic managed)
- Claude Models on Google Cloud (Google managed)
- Microsoft Foundry

Your comparison gets the same entry in each row. Managed Agents is a separate case, in beta and listed only for the Claude API and Claude Platform on AWS.